Inputs keep their class names and outputs are renamed: that is the naming pattern for beta Message Batches (asynchronously processed Messages API requests) in the Claude Java SDK. Code on `client.beta().messages().batches()` still builds a `BatchCreateParams`, taken from the package `com.anthropic.models.beta.messages.batches`. What comes back is a `BetaMessageBatch` for the batch and a `BetaMessageBatchIndividualResponse` for each request's result, replacing `MessageBatch` and `MessageBatchIndividualResponse`.

```java
MessageBatch standard = client.messages().batches().create(standardParams);
BetaMessageBatch beta = client.beta().messages().batches().create(betaParams);
```